**Q: Claude API "spend limit": is that per request, per day, or what?**

It is monthly. A spend limit on the Claude API is the highest cost that API usage can reach in a month. The amount is tied to your usage tier, the level on which your organization is automatically placed, and every tier has its own spend limit. Don't confuse it with rate limits, which also belong to the tier but measure something else: requests per minute and tokens per minute. The Claude Console shows your spend limits at `https://platform.claude.com/spending/spend-limits`.